**Where the `.env` keys for a Zoom Phone integration are listed**

A developer setting up a Zoom Phone integration has to configure OAuth credentials, a secret for verifying webhook signatures and, for Smart Embed, an iframe URL and an allowed origin. One table collects the standard `.env` keys for all three needs, marking each as required, recommended or optional. That table is the page titled "Zoom Phone Environment Variables", which ships with the Zoom Phone skill in the Zoom plugin for Claude. The plugin is partner-built and lives under `partner-built/zoom-plugin` in the GitHub repository anthropics/knowledge-work-plugins.